**Can I get the monday.com plugin for Claude Cowork to set things up for me, like a tracker or a form? What would I even say to it?**

Yes, and the plugin's marketplace listing offers three example requests for creating and editing work. To start a tracker, it suggests "Create a project tracker for the product launch with groups for Planning, In Progress, Review, and Done". For adding and updating a task, the example is "Add a high-priority task to the tracker, assign it to me, and move it to In Progress". Forms are covered by "Build a request form for the design team - project name, deadline, and type of asset needed". All three are written as plain-language instructions that spell out the groups, task details or form fields the user wants in monday.com.